Marisol runs the books for a small landscaping company and spends most mornings in a spreadsheet of invoices. She has heard that Claude can help at work, but she wants to begin with the kind of file she already opens every day.

Claude Academy has a collection that fits her, called "claude-for-work", at academy.claude.com/collections/claude-for-work. One of its steps is named "Set up your everyday tools". That step offers two choices: work in a spreadsheet with Claude, or make a slide deck. The learner picks one of them.

Since spreadsheets fill her day, Marisol opens the collection, finds "Set up your everyday tools" and chooses the spreadsheet option. Her colleague Devon, who builds presentations for client proposals, would go to the same step and choose the slide deck instead.